**Approved, yet the link is refused**

A freelance architect uses a building-specification writer and earlier linked her own Claude organization to it. She now tries to link a client's organization to the same user profile, and the app reports a conflict.

Claude Platform OAuth (beta) calls this `user_profile_already_linked`, and it covers two directions. Either the user profile is already linked to the app through a different organization, as in her case, or the customer's organization is already linked to the app through a different user profile.

The app has to watch for the error in two places. It can arrive as the `error` query parameter on the redirect URI. It can also come from the token endpoint, `https://auth.claude.com/v1/oauth/token`, when the profile or the organization was linked another way between the approval and the code exchange. A clean redirect therefore doesn't rule it out.